A lab manager at a coding bootcamp sets up the classroom computers. The course teaches students to build their own workflows, and he didn't want the ready-made ones that ship with Claude Code, such as `deep-research`, on offer on those machines. So far he had simply asked students to ignore them.

The bootcamp runs Claude Desktop as a third-party (3P) deployment, so a managed config key could replace the request. Claude Desktop v1.15962.0 (2026-06-25) added `disableBundledSkills`, which turned off Claude Code's bundled skills and workflows, `deep-research` among them.

The key applied on the device where it was set. He added `disableBundledSkills` to the managed config, the administrator-provisioned settings, of each classroom computer and left it off the instructors' laptops, where the bundled skills and workflows were still wanted.